**Q: Where do I name the advisor model for a Managed Agents agent in Terraform, and are there limits on which one I pick?**

The `anthropic_beta_agent` resource of the Anthropic Terraform provider has two places for it. One is `multiagent.coordinator.agents.advisor`, a block on an entry in the coordinator's agent list. The other is `multiagent.multiagent_20261001.advisor.enabled`, under the setting that controls whether the session's primary thread can consult an advisor model. Each block takes an optional `model` string containing a Claude model id. The same restriction applies in both places: the model you name must be permitted as an advisor for the agent's own model, which is the one set in `model.id`.